Editors at a publishing house say Claude Desktop on 3P tells them too late that they are running out of allowance. Their admin, Yuki, can move the notice with `inferenceTokenWarningPercent` ("Token limit warning", since version 4.29.0). It accepts an integer from 1 to 100 and warns a user after they have used that percentage of their token limit. Unset, it is 75. Setting 50 warns at the halfway mark, while 100 means the only warning comes at the limit itself.

The key has no effect unless `inferenceMaxTokensPerWindow` (the cap) and `inferenceTokenWindowHours` (the window length) are both set. An earlier threshold is no guarantee either. Usage is tallied each time Claude finishes a reply, so a single long-running request can reach the limit before any warning is shown.